A farm-management app advises growers on whether to irrigate. Claude can call a soil-moisture tool, and the app's dashboard needs the final advice as JSON. The parser assumes that every reply holds that JSON, and it fails whenever Claude asks for a moisture reading first.

The request combines the two structured outputs features on Claude Platform: JSON outputs (`output_config.format`), which shape the response, and strict tool use (`strict: true`), which validates tool names and inputs against a schema. They can be used independently or together in the same request.

With both active on a supported model such as `claude-opus-5-6`, Claude has two possible moves. It might call the tool first, which produces a `tool_use` block, or it might respond with the JSON, which arrives in a `text` block. The app's code must check each content block's type, handling `tool_use` blocks as tool calls and parsing JSON only from `text` blocks.